An operations lead at a wealth management firm is drafting an internal guide for advisors and needs an exact inventory of what comes in the box before the team starts using BlackRock's plugin for Claude.

The BlackRock Advisor Center plugin bundles seven skills, each listed by its identifier:

- `ac360-capability-router`
- `guided-benchmark-selection`
- `guided-portfolio-builder`
- `portfolio-observations-and-opportunities`
- `portfolio-review`
- `tax-and-capital-gains-analysis`
- `wealth-projections`

Each name points to a job: routing requests, picking a benchmark, building portfolios, looking at opportunities, reviewing a portfolio, analysing capital gains and tax, and explaining wealth projections. The plugin's skills use Advisor Center MCP tools, so the guide can describe all seven as parts of one package built on those tools.